A managing director hands an analyst a finished pitch deck the night before a client meeting and asks for one careful pass over all of it. The analyst wants a structured review instead of another tired skim. The ib-check-deck skill, titled "IB Deck Checker", is built for this job. It is part of the Pitch Agent plugin in Anthropic's GitHub repository anthropics/financial-services, and it describes itself as an investment banking presentation quality checker. Given a pitch deck or client-ready presentation, it has Claude read every slide and report findings across four dimensions: number consistency across slides, alignment between data and narrative, language polish against investment banking (IB) standards, and visual and formatting quality control (QC).